"Not copied to your storage." A music school's developer finds those words where she expected a bucket name, while inspecting the workspace behind a lesson-scheduling assistant.

The message appears in the Claude Console on the Workspaces page, in the **Cases, transcripts** entry under **Data retention**. For a workspace using Enterprise Frontier Safeguards (EFS, in beta) on Claude Platform on AWS, that entry should show the bucket where Anthropic sends Transcripts and Safety Cases for the team to read. She can fix this one herself:

1. Open the workspace's Data retention page (`https://platform.claude.com/data-controls/retention`).
2. Select the bucket under **Safety Case and Transcript storage**.
3. Click **Save**.

EFS requires a bucket there even if the Console marks the setting optional, and once saved, the setting can't be cleared while the workspace is on EFS. An entry that is missing or shows another bucket calls for contacting the Anthropic account team before sending real traffic.